**Q: I need the `ant` CLI to run a worker for a Claude Managed Agents self-hosted sandbox. What are my install options?**

There are three. On macOS, Linux, or Windows Subsystem for Linux (WSL), use the install script:

```bash
curl -fsSL https://platform.claude.com/install/ant.sh | sh
```

Homebrew works on macOS:

```bash
brew install anthropics/tap/ant
```

Building from source takes Go 1.26.11 or later. The binary lands in `$(go env GOPATH)/bin`, so add that directory to your `PATH` if it is missing:

```bash
go install github.com/anthropics/anthropic-cli/v2/cmd/ant@latest
export PATH="$PATH:$(go env GOPATH)/bin"
```

Whichever route you take, run `ant --version` to check the result. For the self-hosted sandboxes beta, install the CLI on the worker host, where the agent's tool calls will run.